Yesterday Claude could reach a theater company's costume-inventory server over HTTPS. Today a developer added an address range as a second `upstream:` block in `values.yaml`, Helm raised no warning, and the certificate setting from the first block no longer applies.

When a key is repeated in `values.yaml`, Helm keeps its last block and says nothing. Settings for the Claude Enterprise MCP tunnel stack must therefore be merged into keys that already exist. On Helm, one `upstream` key sits indented under `gateway.config`, and a rollout `strategy` joins the existing `gateway` key.

```yaml
gateway:
  config:
    upstream:
      tls:
        include_system_cas: true
      allowed_ips:
        - 10.0.0.0/8
        - 100.64.12.0/22
```

The rule of a single `upstream` key holds on Docker Compose too, where the lines go at the top level of `config/mcp-proxy.yaml`. Once the blocks are merged, the developer applies the change.